Your Anthropic account team has the last word before zero data retention (ZDR) traffic starts on Amazon Bedrock, where ZDR applies to a whole AWS account. Once the account is linked, opted in and set to the retention mode `none`, ask the team to confirm that ZDR is on. Only after that confirmation do you move eligible end customers' Claude traffic into the account. Until then, don't tell any end customer that ZDR applies to their requests.